**I'm unsure how to nest things. In the Python SDK, is the opening prompt for a Managed Agents session just a string argument?**

It goes in as an event. Claude Managed Agents takes the first user message through the `initial_events` argument of `client.beta.sessions.create()`:

```python
session = client.beta.sessions.create(
    agent=AGENT_ID,
    environment_id=ENVIRONMENT_ID,
    initial_events=[
        {"type": "user.message", "content": [{"type": "text", "text": "Review the auth module."}]},
    ],
)
```

There are two levels of lists. The outer one holds events, here a single `user.message`. Inside that event, `content` is a list of content blocks, and the prompt sits in a block of type `text`. `AGENT_ID` refers to an agent created beforehand and `ENVIRONMENT_ID` to an environment. Because the event list is non-empty, the session comes back already `running`.